A support analyst who writes Python has a dictionary called `tickets` that maps each ticket ID to its text. Her loop calls Claude once per ticket, and she wants to hand over the whole set at once for a report due later in the week.

A Message Batch on the Claude API does this at 50% less per request, with replies taking up to 24 hours. With the Python SDK, she imports two types, wraps each ticket in a `Request` with a `custom_id` (the ID returned with its result) and `params` (what goes to Claude), and submits the list with one call to `client.messages.batches.create()`. This example uses Claude Opus 5.5:

```python
import anthropic
from anthropic.types.message_create_params import (
    MessageCreateParamsNonStreaming,
)
from anthropic.types.messages.batch_create_params import Request

client = anthropic.Anthropic()

requests = []
for ticket_id, text in tickets.items():
    prompt = f"Summarize this support ticket in one sentence:\n\n{text}"
    requests.append(
        Request(
            custom_id=ticket_id,
            params=MessageCreateParamsNonStreaming(
                model="claude-opus-5-5",
                max_tokens=4096,
                messages=[{"role": "user", "content": prompt}],
            ),
        )
    )

batch = client.messages.batches.create(requests=requests)
```

She keeps `batch.id` for checking on the batch and fetching its results.